**Q: I figured Anthropic's clinical-trial-protocol skill only supports randomized trials, which rules out our rare-disease study. True?**

Not true. In subsection 4.2, Scientific Rationale for Study Design, the skill from the anthropics/healthcare repository accepts either design with a justification. A single-arm trial is justified by rare disease, no standard comparator, ethical considerations or regulatory precedent, citing similar trials. A randomized controlled trial is justified as the gold standard for efficacy, as a regulatory requirement, or on ethical grounds.

The choice of control needs a reason too. Placebo is justified when no effective treatment exists or when the design is placebo plus standard care. An active comparator is justified as the current standard of care or as a regulatory preference.